A script on a laptop, a CI pipeline, an iPhone app and a server without an identity provider all have to tell the Claude API who is calling, since no request goes without a credential. For organizations in the Claude Console (`platform.claude.com`), those four settings correspond, in order, to CLI sign-in, Workload Identity Federation, App Attest and a Developer API key. The identity behind the credential may be an individual user or one of the organization's service accounts.